**Tool schema in Claude tool use**

A tool schema is the JSON schema that a developer creates for a tool function when building tool use with Claude. Tool use means giving Claude functions that it can call during a conversation. The schema is written after the function itself, and it tells Claude what arguments the function expects and how to use it. Claude reads the schema as documentation, and from it understands when to call the tool and how to call it.